**Why replies in the routing example open with a team label**

A reply that begins with "Account Support Response:" shows in its first line which specialist prompt produced it. The other possible openings are "Billing Support Response:", "Technical Support Response:" and "Product Support Response:". These fixed words come from the first numbered guideline of every route prompt, phrased as "Always start with" plus the label, in the support ticket routing example of the Claude Cookbook's "Basic workflows" recipe from December 19, 2024. That Python example selects one of four team prompts per ticket, and it demonstrates the concept without being production code.